**Which changes shift spend and speed the most?**

A team wants its Claude app to answer faster or cost less per request while eval quality holds. The changes with the largest effect are usually not wording edits. They are switching the model and adjusting API parameters, for example `effort`, `max_tokens` and caching. Before any rounds run, the team should say plainly which of these may be touched and which may not. The `/claude-api hillclimb` workflow asks for that explicit statement when it agrees on scope for a cost or latency goal.